**`sessionIdleTimeoutMins` and `autoLoadMutliStream`**

`sessionIdleTimeoutMins` is an `unsigned int` field of `ZoomVideoSDKSessionContext`, the struct passed to `joinSession` in the Zoom Video SDK for Linux. It sets the session idle timeout in minutes. The default is 40, and a value of 0 means the session never times out. Next to it is a bool that auto-loads multiple streams, declared as `autoLoadMutliStream`, with the letters "Mutli" rather than "Multi".

```cpp
unsigned int sessionIdleTimeoutMins; // 0 = never timeout, default 40
bool autoLoadMutliStream;            // Auto-load multiple streams
```